A platform engineer at a logistics company has been keeping a spreadsheet of how much traffic each team's workspace is allowed to send to Claude. The sheet is copied by hand and is usually out of date, so she wants a script to read the figures for one workspace at a time.

The Claude API on Claude Platform has an endpoint for this, List Workspace Rate Limits, which belongs to the beta part of the API reference. It is a `GET` request, and the ID of the workspace goes into the `workspace_id` path parameter:

```
GET /v1/organizations/workspaces/{workspace_id}/rate_limits
```

Each call lists the rate limits of the one workspace named in the path, so her script substitutes a different ID for each team. A plain call shows only limits that were overridden at workspace level, and she adds `include_inherited=true` when the sheet should also show values inherited from the organization.